Couples who use a wedding-planning assistant often go quiet for eight months and then return to the same conversation. Worried that idle conversations expire, the developer built a weekly job that pokes each one to keep it fresh.

The job can be removed. The assistant runs on self-hosted Claude Managed Agents, with the server and database operated by the developer, and there sessions and their history stay in the database until you delete them. The server never deletes a session because of its age, whether the session is archived or not.

This holds when a database is set up; with none, the default, the data lives in memory and a restart erases it. It also means that cleanup is the developer's task: once a wedding is over, the app can delete that session through the API.